Players keep quitting a studio's mini-game ad halfway through, and its creative strategist wishes the tool could notice and suggest a fix. Anthropic's case study said Sett's system could already do a version of this: it could identify parts of an ad that weren't working, such as a puzzle too difficult for players to complete, and automatically ideate simplifications for the next iteration. That ability was a step toward what Sett was building, a fully autonomous user acquisition agent that connects creative generation to performance data and contextual signals about how players engage with playable ads. At the time of the case study, early versions were in development and some components were in production.